**`error_code` on a refused Claude Tag reply mode**

`error_code` appears in only some of the `400` responses that refuse a reply mode, the setting for how Claude takes part in a Slack channel. If the refused request also set the channel up, the Claude Tag API (beta, Claude Enterprise organizations only) gives it the value `slack_channel_set_up_settings_refused`. In every other reply mode refusal, such as one for a channel that was set up earlier, the response has no `error_code`.